**Q: I've used dictation tools for years, and I assume Claude's quick write transcribes me word for word, including when I backtrack mid-sentence. True?**

Not by default. Quick write, the dictation feature in Claude Desktop announced in beta on December 17, 2026, cleans up what you say unless you change a setting. Because of that cleanup, you can correct yourself as you talk. If a word-for-word result is what you want, turn off the setting called Clean up dictation, and quick write will give you your exact words instead. So the verbatim behavior you expected is available, but you have to choose it, since cleanup is on from the start.